Active dissatisfaction with an existing vendor, shown by recent poor reviews of a company's current provider, is usually the warmest buying signal available, according to the scoring guide for lead-finder, a skill in Anthropic's Small Business plugin. It scores 8 on the skill's 0 to 10 signal scale. Two other events share that score of 8. Funding, an acquisition or winning a major contract qualifies because money and new needs arrive together, and a change in leadership or ownership qualifies because incoming decision-makers reconsider their vendors.